Wen wrote a small script that logs how each session ended, and she checks its totals against Prometheus at the end of the month. Her log always shows fewer successful endings than the metric does.

Both numbers come from Claude Code self-hosted environments (public beta, Team and Enterprise plans), but they use different definitions. Her script is a `post-session` hook that reads the `CLAUDE_RUNNER_EXIT_REASON` variable. That variable reports four kinds of event as `interrupted`: a release, a startup timeout, a server deassign, and an archive or delete that the poll noticed first.

The session counters on the runner, the process executing cloud sessions on her hosts, record those same events as `completed`, since the slot was handed back cleanly. Reconciling hook receipts directly against `sessions_completed_total` therefore undercounts completions. Wen should expect the gap, because some of her `interrupted` receipts are `completed` in the counters.